For a project tag key restricted to its list, the Claude API's beta accepts two kinds of value: an active value on that list, or whatever value the project currently holds. A new value has to go on the list beforehand, and an archived one has to be reactivated in claude.ai's settings. The error for this case has HTTP status 400 and the code `tag_value_not_on_list`, with `BetaTagValueNotOnListErrorDetails` as its `details` object.

```
error_code: "tag_value_not_on_list"
```